**Why an oversized MCP message closes the connection**

If an MCP server's connection to Claude Code closes after a very large message, the 16 MiB limit is a likely cause: anything larger is left unparsed and ends the connection. Most transports enforced that size already. Claude Code 2.1.295, dated October 8, 2026, applied the same ceiling to servers connected over WebSocket, the transport named `ws`.